A meal-kit delivery company has two jobs touching its Claude Console organization: an engineer who invites new hires by hand from her laptop, and a nightly job that tidies workspaces. She wants neither to depend on a long-lived secret.

Both can use an access token with the `org:admin` scope, a short-lived credential that manages the whole organization. The way to obtain it depends on who is calling. The engineer is a person at a terminal, so she signs in with the `ant` CLI:

```bash
ant auth login --profile admin --admin
```

The nightly job takes a different route. If the platform it runs on has an identity provider, it uses Workload Identity Federation (WIF). An admin sets this up by creating a federation rule that grants the `org:admin` scope to the workload.